`mcp-audit` is one of the four skills in Axe Accessibility, Deque's plugin in the Claude marketplace. Its description says it should be used when a user asks to "audit accessibility", "fix all a11y issues on this page", "run the accessibility loop", "remediate accessibility until clean" or "scan and fix localhost". The abbreviation a11y in these phrases means accessibility.